The Admin API gained the ability to manage Claude Enterprise members, as Anthropic announced in the Claude changelog on July 14, 2026. The entry, titled "Manage Claude Enterprise members with the Admin API", was labeled Beta and said the feature was in beta for every Claude Enterprise organization. Its scope covered members, invites, groups and custom roles.